**Troubleshooting: Follow-Up Requests to Claude on Amazon Bedrock Do Not Use the Prompt Cache**

*Expected behavior.* With prompt caching, the first request makes Claude process all the content and write its work, up to a marker called the cache point, into the cache. Later requests read that work back and skip the reprocessing. When this reuse does not occur, check the following causes.

*No cache point was added.* Claude on Amazon Bedrock does not cache automatically. If tool definitions are the content you meant to cache, the tools list needs a `cachePoint` entry after the tool specs. In this Python example, the two schema variables hold the tool specifications:

```python
tools = [
  {"toolSpec": add_duration_to_datetime_schema},
  {"toolSpec": get_current_datetime_schema},
  {"cachePoint": {"type": "default"}}
]
```

*The content changed.* A cache read requires everything ahead of the cache point to be completely identical to the earlier request. One extra word is enough to break the match. Turning "Summarize this" into "Please summarize this" forces Claude to process everything from scratch.

*The content is too short.* The Claude with Amazon Bedrock course sets the minimum at 1024 tokens, totalled over all messages and parts before the cache point. A test that sends only "Hi there!" caches nothing. Repeating that phrase roughly 500 times produces content long enough to qualify.

*Too much time passed.* The same course states that the cache lives for just 5 minutes. Send the follow-up request shortly after the first one when testing, since caching pays off mainly for content repeated within a short window.